Inference hooks can deny a request at three points: an uploaded file before it is stored (`"file"`), a prompt before the model runs (`"prompt"`), or the tool calls in a model response before any of them run (`"tool_call"`). The organization's endpoint receives this value as `type`. In the Claude Compliance API feed, `GET /v1/compliance/activities`, the same value appears on the `inference_hooks_request_denied` activity as `event`, and a missing `event` should be read as a denied prompt.